An admin who wants to grant one Slack channel or workspace a single item in Claude Tag, without building an access bundle to carry it, uses `Add` on that page's Claude's access table. The same table shows everything already reaching the place: connections (labeled as connectors), plugins, skills, repositories and bundles. Each row's origin is given in a column named Inheritance. People's personal connectors are absent from it, since it covers only the connections that are Claude Tag's own.